**Showing a tool's result inside the conversation**

As first written, the `roll_dice` tool in the "Build your first MCP server for Claude" quickstart returns a line of text:

```text
Rolled 3d20: [16, 10, 20] total=46
```

A developer who wants people to see the dice themselves within the Claude conversation can build a small interface that displays them. The way to do that is to add an interactive UI to the MCP server, the program that provides the tool to Claude.